**Q: I live in VS Code. Can the Claude Code chat use the whole panel yet, and what else did 2.1.349 tweak there?**

It can. Claude Code 2.1.349 added a `full` option to the `claudeCode.transcriptWidth` setting, which lets the chat fill the panel in the new look. The plan tab now follows the same setting in the new look, so plans can be wider than before.

Two smaller VS Code changes came with it. A one-time notice tells you when `~/.claude/CLAUDE.md` no longer loads because `CLAUDE_CONFIG_DIR` is set. Autosave also saves a file before Claude reads it with simple shell commands such as `cat` or `head`, and before some `sed` edits.